# Anthropic and guest speakers at Code with Claude San Francisco: a comparison

Anthropic held Code with Claude San Francisco on May 6, 2026, in San Francisco, CA. Some recorded talks had only Anthropic speakers, while others included people from outside companies. The table compares seven of those talks by speaker affiliation.

| Talk | Anthropic speakers | Guest speaker |
|---|---|---|
| What's new in Claude Code | Dickson Tsai | None |
| Memory and dreaming for self-learning agents | Mahesh Murag | None |
| The expanding toolkit | Lucas Gonzalez | None |
| How to get to production faster with Claude Managed Agents | Jess Yan, Lance Martin | None |
| Live coding session with Boris Cherny and Jarred Sumner | Boris Cherny, Jarred Sumner | None |
| Caching, harnesses, and advisors: Building on Claude at GitHub scale | Brad Abrams | Mario Rodriguez, GitHub |
| Building with Claude Managed Agents and Asana AI teammates | None | Arnab Bose, Asana |

The two guest talks differed in their lineups. GitHub's session was shared, with Mario Rodriguez presenting alongside Anthropic's Brad Abrams. Asana's session lists Arnab Bose as its only speaker.

Claude Managed Agents appears in two titles, one in each group. Jess Yan and Lance Martin of Anthropic gave the talk whose title refers to getting to production faster, and Bose gave the one that pairs the product with Asana AI teammates.